**To start fresh, I want to POST an empty IP allowlist for our Claude organization and rebuild it. Will the API let me?**

Not while the allowlist is on. The Admin API's IP allowlist endpoint (beta, `admin-ip-allowlist-2026-10-22`) rejects an empty list with 400 `ip_allowlist_cannot_remove_last_range`. Either keep a range or turn the allowlist off in settings beforehand.

Two related errors also apply only while it's on. A new list that doesn't cover the address you're calling from returns 400 `ip_allowlist_would_lock_out`; add a range covering the address in `current_ip`. Calling from an address that isn't listed returns 403 `ip_not_in_allowed_range`; use a listed address, or retry later if you just added its range.

Look for the code in `error.details.error_code`. Fields such as `current_ip` sit next to it in `error.details`.